`tool.list` plugin hooks in Claude Code can add tools or remove them. Claude Code 2.1.323, released on November 12, 2026, changed these hooks so that the tools they add or remove apply to the model and to every agent. A plugin author who drops a tool in a `tool.list` hook should expect the removal to reach all agents along with the model.